If an application edits the reasoning text that Claude returned with extended thinking and then sends that message back in a later conversation turn, validation fails. Claude's thinking blocks, which carry the model's reasoning process, are protected so that such changes can be detected. For developers working with Claude on Google Cloud's Vertex AI, the protection is visible in the assistant message JSON as a long cryptographic token under the thinking block's `signature` key.